Owen writes a newsletter on health technology. A reader has asked him whether Anthropic's tool for agents that click and type through software on a screen can now be used for regulated health work, and Owen wants to report the answer precisely.

The tool is computer use on the Claude Platform, which lets an agent operate software from a screenshot, including applications never built for automation. When computer use became generally available, Anthropic stated that it "is also now eligible for HIPAA-regulated workloads under our BAA." BAA stands for business associate agreement. Owen should keep the condition in his write-up: the eligibility is under Anthropic's BAA, and Anthropic made this statement about computer use. It appeared among the changes at general availability, beside the updated tool's ability to take several actions per turn.